**Where to grant outside folders and set the auto memory directory**

To give Claude Code an outside folder while `blockWritesOutsideWorkingDirectories` or `blockReadsOutsideWorkingDirectories` is turned on, run `/add-dir`. To set `autoMemoryDirectory`, put it in the file at the repository root. Both instructions follow from version 2.1.359, released January 5, 2027, which limited one file. It began ignoring `autoMemoryDirectory` there, and it stopped accepting outside-folder grants from there while either block setting is on. That file is a subfolder's own `.claude/settings.local.json`.